Before writing a thin wrapper class for a genealogy research app, a Python developer lists what it must do with an agent session: listen live, pass along instructions, and look back at what already happened.

The Python SDK for Claude Managed Agents (beta, header `managed-agents-2026-04-01`) has one method for each job under `client.beta.sessions.events`. All three take the session ID as their first argument. `stream` opens a live event stream and is used as a context manager, `send` takes a list of events, and `list` returns the session's event history.

```python
with client.beta.sessions.events.stream(session.id) as stream:
    client.beta.sessions.events.send(
        session.id,
        events=[
            {
                "type": "user.message",
                "content": [{"type": "text", "text": "Build a timeline from the census notes"}],
            },
        ],
    )
    for event in stream:
        if event.type == "session.status_idle":
            break

history = client.beta.sessions.events.list(session.id)
```

A stream carries only events emitted after it opens, which is why `send` sits inside the `with` block.